Unix-style paths, which separate directories with forward slashes, belong in every Agent Skill on Claude Platform, including one authored on Windows. They work across all platforms. Windows-style paths, which use backslashes, cause errors on Unix systems. The rule covers each file path that the Skill gives to Claude, for scripts and reference files alike.

```text
Good:  scripts/helper.py   reference/guide.md
Avoid: scripts\helper.py   reference\guide.md
```